**Pagination for Claude Enterprise groups and custom roles**

*I wrote a pager for the Admin API member list using `after_id` and `has_more`, and I'd like to reuse it for groups. All the list endpoints page the same way, right?*

They don't. ID-based paging applies to member and invite lists. The group list (`GET /v1/organizations/rbac_groups`) and the custom-role list (`GET /v1/organizations/rbac_roles`) rely on an opaque cursor, a value you hand back as you received it.

Each response contains a `next_page` value. Send it unchanged as the `page` parameter of the following request, and repeat until `next_page` is `null`, which marks the end of the list. Your Claude Enterprise tooling therefore needs two loops: one driven by IDs and `has_more`, and one driven by `next_page`.